`request_source` is a field on the Compliance API activities `workspace_spend_limit_created` and `workspace_spend_limit_deleted`, which `GET /v1/compliance/activities` returns when a workspace-level API spend limit is created or deleted. It has three possible values: `"admin_api"`, `"console"` and `"unspecified"`. The field is both optional and nullable, so an activity may omit it or set it to null.